A hospital network's data engineer, Rosa, wants to look through cloud products, open the one that seems best, and see similar options. She would also like to put an open question to the catalog and clear the conversation once her research ends.

The AWS Marketplace plugin for Claude lists three solution tools:

```
search_aws_marketplace_solutions
get_aws_marketplace_solution
get_aws_marketplace_related_solutions
```

By name, these cover searching for solutions, getting a single solution, and getting related solutions, which follows the path Rosa has in mind. Two more tools on the plugin's Claude marketplace listing match her other wishes:

```
ask_aws_marketplace
delete_aws_marketplace_conversation
```

The first is named for asking AWS Marketplace, and the second for deleting a conversation. These five belong to the plugin's 11 tools; the other six are three report tools and three file tools.